**Q: With eager tools on, how do I stop `delete_file` from running until I've approved it?**

In the Anthropic TypeScript SDK's beta tool runner, pass the call to `runner.deferToolCall()` when you see it. It won't have started yet, and it is held until your loop body ends.

```ts
const runner = anthropic.beta.messages.toolRunner({
  model: 'claude-sonnet-5-6',
  max_tokens: 1000,
  messages: [{ role: 'user', content: 'Clean up the log files in /tmp/demo.' }],
  tools: [listFiles, deleteFile],
  stream: true,
  runToolsEagerly: true,
});

for await (const messageStream of runner) {
  for await (const event of messageStream) {
    if (
      event.type === 'content_block_start' &&
      event.content_block.type === 'tool_use' &&
      event.content_block.name === 'delete_file'
    ) {
      runner.deferToolCall(event.content_block);
    }
  }

  const held = runner.deferredToolCalls;
  if (held.length > 0 && !(await confirm(held))) break;
}
```

`listFiles` and `deleteFile` are your tools, and `confirm` is your approval function. Because `runner.deferredToolCalls` lists held calls without waiting, read it after the stream ends. The `break` here means that the held call never runs.